**`CLAUDE_CODE_USER_DIALOG_TIMEOUT_MS` in Claude Code**

`CLAUDE_CODE_USER_DIALOG_TIMEOUT_MS` is a Claude Code environment variable that sets a deadline, in milliseconds, for the dialogs covered by the `dialogExpiry` setting. When both are present, the variable overrides the setting. A value of `0`, or any negative number, disables the deadline. Claude Code ignores the variable in project and local settings. This shell example for macOS, Linux, or WSL gives those dialogs a deadline of 60 seconds:

```bash
export CLAUDE_CODE_USER_DIALOG_TIMEOUT_MS="60000"
claude
```